**Q: I run Claude Code with my API key and figured that would be enough for everything. Why can't it publish artifacts?**

An API key doesn't qualify. Publishing an artifact, the live page Claude Code hosts on claude.ai, requires a session backed by a claude.ai account. Sessions that use an API key, a gateway token, or a cloud-provider credential cannot publish. In the CLI or desktop app, sign in with:

```text
/login
```

Claude Tag sessions are the exception to the sign-in step: they need none. Until the authentication requirement is met, Claude writes a local HTML file or says it cannot publish. Your account also needs a Pro, Max, Ultra, Team, or Enterprise plan.